**Q: First week with the Anthropic Go SDK. Can I see one search result struct with real values in every field? Type signatures alone aren't clicking for me.**

Here is an `anthropic.SearchResultBlockParam`, the Go form of the Claude API's `search_result` block, filled in for a page about authentication:

```go
anthropic.SearchResultBlockParam{
    Source:    "https://docs.example.com/auth",
    Title:     "Authentication",
    Content:   []anthropic.TextBlockParam{{Text: "Send the API key in the Authorization header."}},
    Citations: anthropic.CitationsConfigParam{Enabled: anthropic.Bool(true)},
}
```

`Source` holds the page's URL here, and `Title` holds its name, "Authentication". `Content` holds the passage that your application retrieved, as a slice of text blocks with one entry. `Citations` turns citing on for this result. Swap in your own URL, title and passage, and the cited text will come back on each response `TextBlock`'s `Citations`.